Suppose a newly written Python tool, `send_slack_message`, should join the `knowledge` tools already present in Anthropic's agent-sdk-workshop. No new server is needed, but the tool is recorded in two places. One is the list of functions given to the Agent SDK's `create_sdk_mcp_server()`:

```python
tools=[search_knowledge_base, read_document, send_slack_message],
```

The other is the list of full tool names under the `"knowledge"` key of the `TOOL_CATALOG` dict, which gains this string:

```python
"mcp__knowledge__send_slack_message",
```

Making both edits is how a tool is registered in an existing category.